Priya manages a product design group, and her director has asked for a short list of ground rules before AI agents join the team's work. Her first draft runs to twenty bullet points with nothing tying them together.

Claude Academy's course "Building Effective Human-Agent Teams" offers a shorter frame. It names four principles of healthy human-agent teams, meaning teams in which people and AI agents work together:

1. Clear roles
2. A written north star, which is a clear goal that everyone can point to
3. Gradual release
4. The right information access

Priya can sort her twenty bullets under these four headings and see which principle her draft neglects. Learning to apply all four is a stated objective of the course's organizational checklist lesson, along with identifying the team norms that help agents support a team effectively.